"Download Code Artifact Content" is one of the Apps endpoints in the Claude Compliance API. It is a GET request whose path takes the Artifact's identifier, `artifact_id`, followed by `/content`:

```
GET /v1/compliance/apps/code/artifacts/{artifact_id}/content
```

The endpoint streams the Artifact's current content as the body of the response. That body arrives in chunks, and the response carries no `Content-Length` header. No version identifier appears in the path.